**Q: I want to adjust settings for individual browser actions instead of the whole toolset. How is that organized in the Claude beta Messages API?**

`BetaBrowserToolsetConfigs` is the per-member configuration for `browser_toolset_20260801`. A member is one tool within that toolset, such as `wait`, `zoom` or `triple_click`. The object has one optional field per member tool, and each field is keyed by the member name. That key is the same name the member's `tool_use` blocks carry, so the action that appears with `name: "triple_click"` is configured under the key `triple_click`. Individual members have their own override types, for example `BetaBrowserTripleClickConfig` for `triple_click` and `BetaBrowserWaitConfig` for `wait`.